**Q: How does the claude-automation-recommender skill suggest deciding which tools a subagent should get?**

The skill, part of the claude-code-setup plugin, includes a tool access guide in `subagent-templates.md`. The guide defines three access levels for subagents, the specialized Claude instances that each have their own tool access, and every level adds one tool to the level before it.

| Access level | Tools | Use case |
|---|---|---|
| Read-only | Read, Grep, Glob | Reviews, analysis |
| Writing | + Write | Code generation, docs |
| Full | + Bash | Migrations, testing |

Among the skill's templates, security-reviewer and ui-reviewer have the Read-only set, test-writer and api-documenter have the Writing set, and migration-helper has the Full set of Read, Write, Grep, Glob and Bash.